To make Claude open `@`-referenced files and directories through its own file tools, with no contents or listings inserted into the conversation automatically, Claude Code v2.1.299 or later offers a switch. With it on, Claude receives only the paths and a note telling it to read them. The switch is `CLAUDE_CODE_DISABLE_FILE_MENTIONS` with the value `1`. Placement matters: the shell, the user settings `env` block and the managed settings `env` block all work, while a value in project or local settings has no effect.